**Troubleshooting notes: results that look different in Claude Code 2.1.328**

Each entry describes something a Claude Code user may see after moving to version 2.1.328 and the change behind it.

**A review has no cleanup suggestions.** On most models, `/code-review` was narrowed to bugs and violations of CLAUDE.md. Run `/simplify` for reuse, simplification and efficiency cleanups. Findings on most models carry one of three marks, Important, Pre-existing or Nit, and every summary closes with a suggested fix. A list reading "Code review found no issues." means the review was clean.

**Pressing Enter repeatedly in `/bug` sends nothing.** The command now asks Yes or No first, so repeated Enters neither send a report nor open GitHub.

**The `/list-agents` list is visible only to you.** That is by design, and Claude lists sessions itself when it needs to.

**A Bash command is refused with a message about the sandbox.** When a sandbox can't start and `sandbox.failIfUnavailable` is not set, the next sandboxed Bash command is refused and says that the sandbox is off for the session.

**A command ran outside the sandbox.** A PermissionRequest hook may have rewritten it. A shell command that such a hook turns into a sandbox-excluded command runs outside the sandbox.

**Nested subagents share a time limit.** With `CLAUDE_CODE_FORK_SUBAGENT=0` set, a subagent waits for its own subagents by default in `claude -p`, the Agent SDK, desktop and VS Code. Under `claude -p`, one 10-minute wait covers a background subagent together with those it waits for, and raising `CLAUDE_CODE_PRINT_BG_WAIT_CEILING_MS` allows longer chains.